**Timeline: five activities for one Security posture control**

Follow a single control, one that is not a manual control, through the Compliance API Activity Feed. Every row is an `org_security_control_attestation_updated` activity created after October 23, 2026 (UTC). The attestation is the value that the organization recorded for the control.

| Step | `action` | `previous_status` | `status` | `actor` type |
| --- | --- | --- | --- | --- |
| 1 | `attested` | absent | `accepted_risk` | `user_actor` |
| 2 | `changed` | `accepted_risk` | `completed` | `user_actor` |
| 3 | `lapsed` | `completed` | `completed` | `system_actor` |
| 4 | `renewed` | `completed` | `completed` | `user_actor` |
| 5 | `cleared` | `completed` | absent | `user_actor` |

In step 1 the control had no attestation, so `previous_status` is absent. Step 2 saves a different value.

Step 3 involves no person. The check result or the control's current value stopped matching the one that the attestation was saved against, which can happen with no setting changed, for example when Anthropic rewords the value. `status` names the value that ended, and it equals `previous_status`. The `created_at` of this automatic activity is when the change was recorded, which can be later than the change itself. For the four human steps, `created_at` is the time of the person's change.

Step 4 saves the same value after the lapse. The feed labels that save `renewed` rather than `attested`, and its two status fields match.

In step 5 a person clears the attestation. That activity has no `review_date`, the ISO 8601 date of the UTC day on which an attestation is due to end. The same field is also missing from any save made without an end date.